# Briefing: Preparing an AWS Account for a New Project on the Coding Agent Demo

**Subject.** `riv2025-long-horizon-coding-agent-demo` is Anthropic's AWS re:Invent 2025 demo of an agent that builds apps from GitHub issues on AWS Bedrock AgentCore. The repository is archived and no longer maintained.

**Connecting to existing resources.** Four context variables of the CDK stack, passed with `--context key=value` at deploy time, identify resources in the account. Setting `vpcId` selects an existing VPC, and without it a new one is created. An existing IAM role for AgentCore is named by `agentCoreRoleName`, and an existing IAM user for GitHub Actions by `githubActionsUserName`; both come without a default. The log group config takes the AgentCore runtime ID from `agentRuntimeId`, which defaults to the placeholder `YOUR_AGENT_RUNTIME_ID`.

**Defining the project.** According to the repository's CLAUDE.md, a new project begins with a full specification in `prompts/{project-name}/BUILD_PLAN.md`. `EXAMPLE_TEST.txt`, `DEBUGGING_GUIDE.md` and `system_prompt.txt` are optional additions. The Docker image is then rebuilt and pushed, and the run starts with:

```bash
make launch PROJECT_NAME={project-name}
```

**Clearing an earlier run.** Where the agent has already run, `make reset` wipes its state for a fresh start. The command removes the local and remote `agent-runtime` branch and closes all open issues labeled `agent-building`. It also deletes the SSM parameters `/claude-code/current-issue`, `/claude-code/session-id` and `/claude-code/infra/deploy-state`, empties the S3 buckets for screenshots and previews, and invalidates CloudFront caches.